To decide which Claude models a given role may use, a Claude Enterprise admin sets model entitlements. Capping spending for the whole organization, for a group, or for an individual member is done with spend limits. When a group should draw on a single shared monthly amount, the tool is a pooled group budget. All three help manage usage in the unified Claude experience that merges chat and Cowork.